**How far back can a Claude Enterprise admin expect session transcripts to go in the Compliance API? I need a number for our planning sheet.**

No single number covers it, because retention depends on the session type and on your organization's settings.

Local sessions, which run on users' machines, are kept for 6 years by default. If your organization has set a finite custom conversation retention period, that period applies instead. In organizations with HIPAA readiness enabled, the period is 30 days.

Remote sessions, which run in the cloud, have no default retention period, so the 6-year figure should not be copied into that row of your sheet. Anthropic holds the data for both types. The session endpoints are available only to Claude Enterprise organizations.